**Any example of Claude speeding up routine reporting at a nonprofit?**

Montgomery County Food Bank in Texas has one. According to Anthropic's case study, a monthly reporting spreadsheet used to take Stephanie Arend, the food bank's Data Analytics Manager, a week to put together. With the Claude Fable model and Claude in Excel, the same spreadsheet takes 30 seconds. The case study lists this reporting gain among the food bank's outcomes with Claude, alongside reduced driver and warehouse associate overtime and a partner agency's 40% lower food costs.